**Answering a tab opening, a page read, and a close-up**

Picture three requests in one session. Claude opens a tab with `new_tab`, and your reply is a single `browser_state` block, as it would be for `close_tab`, `switch_tab`, or `list_tabs`. Claude then calls `read_page`, and the output goes back as a `text` block, the type that also carries short acknowledgments like `Clicked element ref_2.` Finally Claude calls `zoom`, which, like `screenshot`, must be answered with an `image` block. All other members use `text`. These rules govern results for the browser use tool, `browser_toolset_20260801`.